**OAuth Client Credentials and Enterprise-Managed Authorization**

OAuth Client Credentials and Enterprise-Managed Authorization are the two authorization extensions available for the Model Context Protocol (MCP) in the `modelcontextprotocol/ext-auth` repository. The first handles machine-to-machine authentication without user interaction. The second gives centralized access control through an enterprise identity provider. Neither is active by default, since each needs explicit support from the MCP client.